**Decision guide: does this fix belong in the system prompt?**

In the `CONTRIBUTING-skills.md` template from anthropics/single-agent-loop-kit, the system prompt of a shared agent is tightly controlled. The central agent team owns it, and no other team edits it. The same team owns the shared end-to-end eval and reviews new skills, tools and evals. A domain team that finds a problem can work through the questions below.

**Is it a hard limit?** Then it belongs in a tool. The template's skill checklist requires hard limits to be enforced in tools, not only written in a skill.

**Is it part of a new skill?** Then it cannot go into the system prompt by way of that skill. A skill is not ready for review unless it adds nothing to the system prompt.

**Does it still seem to need a system prompt change?** Then open a request, and include the failing eval task that motivates it. The template makes that task part of the request.

**What happens to the request?** The central team first tries to fix the failure in one of three other ways:

- with a skill,
- with a tool result, or
- with a deletion.

New sentences in the system prompt come after those options. The template's wording is that they "are the last resort."

A domain team therefore has two routes: shipping a skill under the skill checklist, or sending a request backed by a failing eval task to the central team, which decides how the failure is fixed.